One customer might want all of its agents treated alike, while another wants only a certain workspace or agent ID to reach your MCP server. If you accept Claude Managed Agents workload authorization grants (in beta, by request), give customers both options during onboarding, and let them know which scopes to ask for. If a customer can have more than one account, each account also gets an identifier from you, for example `acme-prod`, and that value goes in `aud_tenant`.